**Interpreting the result of an external key validation**

When the encrypt/decrypt roundtrip that the Claude API runs to validate an external key config fails or times out, the response carries `status` `"failure"` and puts the error message in `error`. When the roundtrip succeeds, `status` is `"success"` and `error` is null:

```json
{
  "type": "external_key_validation",
  "error": null,
  "status": "success"
}
```

In either case `type` is `"external_key_validation"`. The object with this shape, returned by the beta Validate External Key operation, is `ExternalKeyValidateResponse`.